Session length decides whether summarizing a Claude API conversation on the server lowers the bill. In Anthropic's measurements for the platform docs, a short run gained no savings from it, and a long run came out about a third cheaper. An agent whose sessions end early has no reason to expect a cost benefit, whereas one with very long sessions may see a substantial one. This summarize-and-continue edit is named compaction.